# Completion in the Model Context Protocol

The Model Context Protocol (MCP), in specification version 2026-07-28, includes a utility called completion. It gives servers a standard way to suggest values while a user fills in arguments. Two kinds of arguments can be completed: those of a prompt, which is identified by its name, and those of a resource template, which is identified by its URI. The suggestions are contextual, so a user who has typed `py` into the `language` argument of a `code_review` prompt might be offered `python`, `pytorch` and `pyside`.

The feature is modeled on code completion in an IDE. An application might show a dropdown or popup menu of candidates while the user types and let the user filter the list and select an entry. That is one possible design. MCP does not mandate any particular interaction model, and an implementation is free to present completion through whatever interface pattern suits its needs.

A server that supports completions MUST say so by declaring the `completions` capability:

```json
{
  "capabilities": {
    "completions": {}
  }
}
```

The exchange itself is a repeating request and response between client and server. When the user types into an argument, the client sends a `completion/complete` request, and the server answers with suggestions. When the user continues typing, the client sends `completion/complete` again, and the server replies with refined suggestions.